**`disable_parallel_tool_use: true`: one meaning or several?**

Claude API. Two services of ours set this flag with different `tool_choice` types. Same outcome?

**Answer:** The outcomes differ, because the flag's effect depends on the `type` next to it in the `tool_choice` object.

| `tool_choice` type | Effect of `disable_parallel_tool_use: true` |
|---|---|
| `auto` | At most one tool call per response |
| `any` | Exactly one tool call |
| `tool` | Exactly one tool call |

Under `auto`, a response can contain no tool call at all, since Claude may answer in plain text. Under `any` or `tool`, a single call is made. Those two types rely on forced tool use, and models without forced tool use return a 400 error for them. Claude Opus 5 is one model that supports forced tool use.